A vault that holds the MCP server's credential is what you give a new self-hosted Claude Managed Agents session after a `401` error from that MCP server. The new session matters because your server never retries some MCP connection failures. Correct the failure and send the existing session a message first. If its MCP tools are still missing afterward, start over in a new session.